**Code review: a date and time tool schema for Claude**

A pull request adds this Python tool specification for Claude tool use, where a specification is the dictionary that describes a function to Claude:

```python
get_current_datetime_schema = {
    "name": "get_current_datetime",
    "description": "Returns the current date and time formatted according to the specified format",
    "input_schema": {
        "type": "object",
        "properties": {
            "date_format": {
                "type": "string",
                "description": "A string specifying the format of the returned datetime. Uses Python's strftime format codes.",
                "default": "%Y-%m-%d %H:%M:%S"
            }
        },
        "required": []
    }
}
```

**Comment on `description`.** This field is crucial for helping Claude understand the tool. It should explain what the tool does, when to use it, and what it returns, and the target length is 3-4 sentences. The current text is a single sentence about the return value. I suggest expanding it and adding a statement of when the tool should be used.

**Comment on `required`.** An empty list means that no argument is required. That agrees with the `"default"` of `"%Y-%m-%d %H:%M:%S"` on `date_format`, the only argument, so nothing needs to change here.

**Comment on typing.** The schema is a plain dictionary. For better type checking, consider the `ToolParam` type from the Anthropic Python library:

```python
from anthropic.types import ToolParam

get_current_datetime_schema = ToolParam({
    # your schema dictionary here
})
```

I would not block the merge on this point, since `ToolParam` is not strictly necessary for functionality. It is still worth adding, because it prevents type errors when other code uses the schema later.